Sixty requests per minute is the allowance that a Claude Enterprise organization has for Claude Plugins API calls that create, change or delete something. The count is kept per organization and pooled across all such calls, so other write requests use up part of the same allowance as installation-setting updates. One of the endpoints under this shared rate limit is Set Plugin Installation Setting, which writes an organization-owned Plugin's setting for the organization or an RBAC Group.